**Fifty milliseconds per key press**

Each key press in Claude Code gives mods a total of 50 milliseconds to respond. That figure is a shared budget: it adds up the execution time of every hook handling the press, and time spent in mods API calls counts toward it. A mod is a plugin that registers hooks on events, and the event under this limit is `ui.key`. A mod that uses it needs Claude Code v2.1.333 or a later version.